**We use Claude through AWS, and another team uses the Anthropic-managed offering on Google Cloud. Do we still send the environment key when listing work items?**

You don't. On Claude Platform on AWS and on Claude Models on Google Cloud (Anthropic managed), the beta List Work Items endpoint (`GET /v1/environments/{environment_id}/work`) is authenticated with the credentials of the platform you are on. For your AWS team, that means a request signed with AWS SigV4 using an access key ID, secret access key and session token. For the Google Cloud team, it means a bearer token from `gcloud auth application-default print-access-token`.

The environment key as a bearer token is what the endpoint expects when you call it outside those two platforms, such as at `https://api.anthropic.com`, where it also turns away a Claude API key.